A developer at a bike rental company lets an agent check which bikes are free at a station, using a function that runs on the company's server. When returning the answer, he is unsure how to label it. His draft uses the function's name, which can't tell two lookups apart.

Claude Managed Agents (beta, `client.beta` in the TypeScript SDK) identifies the call by an event ID. When the agent calls a custom tool, meaning one the client executes, the session emits an `agent.custom_tool_use` event. That event's `id`, a value such as `sevt_abc123`, is what belongs in the `custom_tool_use_id` field of the `user.custom_tool_result` reply. Here `event` is the call being answered:

```typescript
await client.beta.sessions.events.send(session.id, {
  events: [
    {
      type: "user.custom_tool_result",
      custom_tool_use_id: event.id,
      content: [{ type: "text", text: "4 bikes available." }],
    },
  ],
});
```

The tool's name lives in `event.name` and serves to choose which function to run.